**Memory in Claude Cowork projects**

Memory is enabled for Claude Cowork projects. With it, Claude can remember context from tasks you've run in a project and apply that context to later tasks in the same project. Lessons from one project don't carry over to another. A project does share memory with your chats outside of projects, however. Turning off "Use account memory," found under Memory on the project's page, keeps the project's memory fully separate.